When a recurring Claude Code job needs to reach files and tools on your computer directly, it should execute locally rather than in the cloud; Desktop scheduled tasks do that, whereas cloud scheduled tasks do their work in the cloud. If all you need is quick polling, meaning the same prompt repeated while a CLI session is open, the Claude Code command for it is `/loop`.